Priyanka runs a small event-catering business and hesitates every time she opens Claude. A quick question about scaling a recipe seems to belong in one place and a full costing spreadsheet in another, so she keeps guessing where to begin.

The new Claude experience removes that guess. It merges chat and Claude Cowork, the mode for longer multi-step work, into a single entry point with no mode to choose. Priyanka can ask her recipe question and then, in the same conversation, request research, a report, a spreadsheet, or a presentation. Claude can decide which tool to use, and it hands complex work back as finished files she can edit. Anything that used to be possible only in Cowork is available from any conversation.

The experience is rolling out in stages on Pro, Max, and Ultra plans. Team and Enterprise plans get it where Chat and Cowork unified is turned on.